**Q: My phone buzzes enough already. Won't Claude Duet send me a message for every little thing that happens in my apps?**

No, Anthropic describes a more selective pattern. Claude Duet, the app in which Claude works as a proactive agent, sends one short brief each morning covering the most important items across the user's connected apps, which are the apps linked to it. For the rest of the day it keeps tabs on those apps and messages the user only when something needs their attention. Anthropic adds that it is still tuning Claude Duet's judgment about when to reach out, and that users can tell it what they want to hear about and how often.